**How to customize `/code-review` in Claude Code**

Searching your disk for the instructions behind `/code-review` turns up nothing. The command is a bundled skill, meaning that its instructions ship inside Claude Code, and no `SKILL.md` file exists for you to open or edit. Customization happens in other places, listed here from the smallest change to the largest.

1. **Add project rules.** Write the rules that reviews should follow in a `REVIEW.md` file. The built-in command stays in place.

2. **Test the rules before merging.** Run the following command to try out a `REVIEW.md` change ahead of the merge:

   ```text
   /eval-builder
   ```

   The same command also shows which bugs from your repository's history `/code-review` catches, which is useful when you are deciding whether further customization is needed.

3. **Build a reviewer of your own.** You can write either a reviewer subagent or a review skill. Choose this route when you want review behavior that you author yourself.

4. **Replace the command.** A skill named `code-review`, written as a project skill or as a personal skill, takes the place of the built-in `/code-review`. The name has to be `code-review` for the replacement to happen. Claude Code's rules for resolving skills that share a name cover this case.

For example, a team that only wants reviews to flag a banned logging call can stop after steps 1 and 2. A team that wants `/code-review` itself to follow a procedure it wrote needs step 4.